A support lead, Rafael, reports that the team's Zoom bot never shows its replies in chat, and the developer, Ingrid, needs a place to start. The Team Chat troubleshooting guide in the Zoom plugin for Claude, from Anthropic's knowledge-work-plugins repository, lists three common causes of chatbot messages not appearing in Team Chat. The first is a wrong `to_jid`, the recipient field, which should be the `toJid` from the webhook payload:

```javascript
await sendMessage(payload.toJid, accountId, content);
```

The second is a missing `account_id`, which chatbot messages require and which is sent alongside `robot_jid` and `to_jid`:

```javascript
{
  "account_id": process.env.ZOOM_ACCOUNT_ID,
  "robot_jid": process.env.ZOOM_BOT_JID,
  "to_jid": toJid
}
```

The third is an incorrect content format, such as a bare `{ "text": "Hello" }` instead of a `content` object holding a `body` array.